**Q: What new buttons did Claude Code 2.1.336 put in VS Code? I keep hitting sign-in errors, and I'd love to see what Claude actually sent to my MCP server.**

For sign-in, there are two. The sign-in screen's error box gained a "Try again" button, which checks again whether Claude Code starts and who is signed in. The error shown after your organization's sign-in has ended gained a "Sign in again" link.

Two more are in the extension's new look. MCP tool rows have a "Request" control that shows what Claude asked the server. The image preview has an "Open in editor" button, which shows a screenshot at full size in an editor tab.